**Q: The CA in the Docker MCP tunnel quickstart lasts 3650 days, so the server certificate does too, correct?**

No. The server certificate generated by the mcp-tunnels plugin's `/create-docker-mcp-tunnel` command is valid for 90 days; only the CA (certificate authority) certificate gets 3650. The server certificate uses an RSA 2048 key, is signed by your CA, and has the tunnel domain as its CN (common name).

Its extensions are written to `data/tls.ext`:

```bash
cat > data/tls.ext <<EOF
subjectAltName = DNS:${TUNNEL_DOMAIN},DNS:*.${TUNNEL_DOMAIN}
authorityKeyIdentifier = keyid,issuer
extendedKeyUsage = serverAuth
EOF
```

The `subjectAltName` line covers both the tunnel domain itself and its wildcard, `*.<tunnel-domain>`.